**A dashboard request in the middle of a tuning run**

Halfway through an eval hill-climbing run, a user finds the lite report too sparse and asks for a dashboard. Overwriting the generated report would be the wrong response. Under `/claude-api hillclimb`, the dashboard becomes its own page placed beside `report.html`, which stays as the builder wrote it. Charts and on-page diffs are handled the same way. The claude-api skill's report schema covers this under the heading "Pages beyond `report.html`".